A procurement tool uses an agent to draft purchase orders, then pauses on a tool call until a manager responds through the company's app. One manager leaves for a two-week vacation. The developer, running self-hosted Claude Managed Agents on Docker Compose, worries that the drafts will be swept away after a week and considers sending dummy messages to keep the session fresh.

The dummy messages aren't needed. On Docker Compose, a session that is waiting for your client or a worker to answer a tool call keeps its volume for as long as it waits. The volume is the session's `/workspace` storage, where the agent keeps its files.

The 7-day removal for idle sessions covers only those with no tool call waiting. While the purchase-order call remains unanswered, the drafts stay in place, and they'll be there when the manager returns and the app answers.